Which embedding model suits a coding agent built on Claude that has to find relevant code by meaning? Anthropic supplies no embedding model, but Voyage AI, a third-party provider, has one aimed at code retrieval and agentic coding: `voyage-code-4`. Two other fields have a dedicated Voyage AI model as well. For legal work the model is `voyage-law-2`, and for finance-related work it is `voyage-finance-2`. All three output embeddings, which are numeric vectors whose similarity reflects the semantic similarity of the texts behind them.